Platform availability for fallback credit is beta everywhere it is offered: the Claude API, Amazon Bedrock (bedrock-runtime included), Claude Platform on AWS, Microsoft Foundry, and Claude Models on Google Cloud in both its Anthropic managed and Google managed forms. The feature gives a refusal a credit token that a retry on another model redeems to avoid paying twice for caching. On Amazon Bedrock and on the Google managed offering, workspaces do not exist, so the token is bound to the caller identity.